Maintaining a JSON schema string by hand has become a chore for the author of a literary-magazine newsletter tool. Whenever the Java class changes, the string drifts out of step with it.

Structured outputs in the Claude Java SDK let the class serve as the definition. Passing it to `outputConfig` on `MessageCreateParams.builder()` generates the schema automatically, aligned with the JSON Schema subset that structured outputs support. The result of `.build()` is then a `StructuredMessageCreateParams` typed to that class:

```java
import com.anthropic.core.JsonSchemaLocalValidation;

static class BookList {
    public List<String> books;
}

void main() {
    StructuredMessageCreateParams<BookList> createParams = MessageCreateParams.builder()
        .model(Model.CLAUDE_OPUS_5_6)
        .maxTokens(2048)
        .outputConfig(BookList.class, JsonSchemaLocalValidation.NO)
        .addUserMessage("List some famous late twentieth century novels.")
        .build();
}
```

This request targets Claude Opus 5.6. The argument `JsonSchemaLocalValidation.NO` disables the SDK's local schema check and is meant for compatibility issues; `outputConfig(Class<T>)` on its own performs that check.